**Q: I heard Anthropic and one of the big investment firms announced something in September 2026. Who was it, and what happened?**

That was T. Rowe Price, a global investment management firm. On September 10, 2026, T. Rowe Price and Anthropic announced the expansion of Claude across the firm's investment organization. At the time of the announcement, the firm's portfolio managers and analysts were working with Claude and Claude Cowork on their research, and its developers were building investment tools with Claude Code. T. Rowe Price named three areas of its investment process where Claude was in use: research, multi-step processes, and tool building.